Patterns and policies that a customer has written for endpoint, server, and collaboration software can be extended to cover Claude too. Chat content, artifacts, and responses are all compared with the customer-defined privacy policies by the Data Security Engine, and detection and audit events appear in Trellix Helix. This is the Trellix integration with the Claude Compliance API. Because the API provides conversation content for Claude Enterprise and not for Claude Platform, the chat content to check comes from Claude Enterprise, where the Primary Owner enables the API.